Homebrew's Python and most recent Linux system Pythons turn down a `pip install` that is run outside a virtual environment. For that reason, the setup for the Tamberwick Home support-desk example in anthropics/single-agent-loop-kit first creates and activates an environment named `.venv`, and only then installs the `anthropic` package, which is the Anthropic SDK:

```bash
python3 -m venv .venv
source .venv/bin/activate
pip install anthropic
```